A certificate renewal runbook for Claude Platform MCP tunnels (research preview) on Docker Compose can end as soon as the new server certificate is written to disk. No restart step follows, whether the setup component produced the certificate or an operator signed it with `openssl`. The reason is that the tunnel's proxy keeps polling one file and automatically reloads it. That file is the one named by the proxy config field `tls.cert_file`.